Creating a folder, updating a file, moving items to another location or sharing them are actions that depend on permissions when an AI assistant performs them in WorkDrive. Once the required permissions are in place, all four operations (create, update, move and share) are available for both files and folders. The Claude marketplace connector that offers them under this condition is the Zoho WorkDrive MCP connector.